Allowing a Git host in self-hosted Claude Managed Agents is a four-step procedure. First, list the host in `git.allowed_hostnames` and the pushable branches in `git.allowed_push_refs` in the settings file. Second, deal with a hostname that resolves to a private address: add it to `git.private_hostnames` if you control its DNS records, or use the IP address if you don't. Third, trust the host's private certificate authority if it has one. Fourth, apply the change. Agents can force push to allowed branches, so protect important ones on the host.